**Seeing each time Anthropic uses your key**

An engineer on a restaurant ordering bot, built on Claude Platform, wants a dashboard panel showing when Anthropic uses the team's encryption key. His first idea is to estimate usage by counting requests in the application's own logs.

A direct record is available. With customer-managed encryption keys (CMEK), Anthropic asks your key management service (KMS) to wrap or unwrap the data keys that encrypt stored data. Your cloud's audit log can record every operation Anthropic performs with the key, so the panel should read from that log.

Two details affect the build. In some setups you have to turn the logging on yourself, and where that applies it is a listed prerequisite of CMEK setup for that KMS. Also, in AWS CloudTrail some entries are expected errors, so an error entry there does not always signal a fault.